**Get Connector Request with curl**

Get Connector Request, an endpoint in the Claude API's beta Connectors API for Claude Enterprise organizations, can be called from a shell with curl. `$DIRECTORY_CONNECTOR_ID` holds the `mcpd_`-prefixed ID of the connector's directory listing, and `$ANTHROPIC_API_KEY` holds an accepted key, such as an Admin API key with the `read:connectors` scope.

```bash
curl https://api.anthropic.com/v1/organizations/connector_requests/$DIRECTORY_CONNECTOR_ID \
    -H 'anthropic-version: 2026-10-21' \
    -H 'anthropic-beta: ce-connectors-2026-09-16' \
    -H "Authorization: Bearer $ANTHROPIC_API_KEY"
```

The call retrieves the organization's Connector Request for that connector.